Sailors ask a passage-planning iPad app about harbor facilities. Claude searches the web and, in the same turn, calls the app's own on-device function for the boat's draft. On those turns, the developer's "sources" row shows the search with no results attached.

Claude for Foundation Models, the beta Swift package for Apple's Foundation Models framework on the OS 27 betas, exposes server tool calls such as web searches as `ClaudeServerToolActivity` values in two ways. `claudeServerToolActivity(for:)`, called on a `Transcript.Response` entry, shows where a call happened within a response. `session.transcript.claudeServerToolActivities` lists every call in the conversation.

When the model also calls a client-side tool in that turn, the server tool's result can arrive in a later response. The per-segment method then returns the call with no `outcome`. Only `claudeServerToolActivities` pairs the call with its result, so the sources row should read from that list.